One layer or two: that is the difference among objects in the bucket of a Claude Platform workspace that combines customer-owned storage with a customer-managed key (CMEK), the key attached to the workspace. Objects with a single layer are encrypted under the bucket's key alone, and these are Transcripts and Safety Cases. Content with two layers is encrypted by Anthropic under the CMEK first and by the storage service under the bucket's key second, and this is Sealed Safety Data.